`ANTHROPIC_API_KEY` and `ANTHROPIC_AUTH_TOKEN` are the two environment variables through which the Anthropic Python SDK client can pick up Admin API credentials for Claude Platform. The first can hold an Admin API key, and the second holds an access token with the `org:admin` scope. With both set, the SDK and the `ant` CLI send the API key. Unset `ANTHROPIC_API_KEY` when you want the token to be used.

```python
import anthropic

# Credentials come from the environment.
client = anthropic.Anthropic()
```